# On-call runbook: a Claude stream shows no text for a long time

**Alert:** a streaming Claude API request with thinking has produced no visible text, or a timeout closed it.

**Step 1. Look at events, not characters.** During thinking, the Claude API keeps the stream open with events that carry no text, such as `thinking_delta` events (the deltas that stream a thinking block) with an empty `thinking` string. If those are arriving, the connection is alive.

**Step 2. Don't trust a frozen token counter.** Services that send the `thinking-token-count-2026-05-13` beta header receive `estimated_tokens` values, which approximate how much Claude has reasoned. The estimates come at irregular intervals, so a counter that stops moving doesn't show that the response has stalled.

**Step 3. Find the timer that fired.** If a client or proxy counts the time since the last piece of text, change it to restart on every event, or give it a longer timeout.

**Step 4. Check for LiteLLM in the path.** The LiteLLM gateway's OpenAI-format routes, `/chat/completions` among them, drop the empty events. Long thinking can then end in a timeout, and a service that never displays thinking summaries is exposed too. Apply one of these fixes:

| Fix | Where it is made |
| --- | --- |
| Raise the timeout | The client |
| Call LiteLLM's `/v1/messages` route | The client's request path |
| Set `sse_keepalive_ping_interval_seconds` to `15` under `litellm_settings` | The LiteLLM proxy's configuration file |

**Step 5. Record the cause.** Note which timer fired, which route the request used and which fix was applied, so the next responder can skip ahead.